**Switching agents in a running session**

A session that is already running in the Claude Agent SDK for TypeScript can change its active agent, and the change applies from the next turn. A value of `null` for `agent` resets it on the same schedule.

```ts
applyFlagSettings({ agent: null })
```

This live behavior came with release 0.3.161. The more general rule, that `null` on any top-level key clears a flag-settings override, dates from release 0.2.132. Both are features of `applyFlagSettings()`.